Some recommended settings are out of Anthropic's view, such as a setting that is configured in a different vendor's console. Security posture, the claude.ai page that compares an organization's Claude settings with Anthropic's recommended security controls, still covers them, but because Anthropic cannot read the setting, a person determines the result. Security posture calls these manual controls, and the control with the identifier `oauth_conditional_access` is an example.